`tool_use`, when it appears as the `stop_reason` of a Claude Messages API response, means that Claude asked for a tool and paused. The response is an intermediate step, not the answer. Your code owes the API a further request that carries the tool's result. This back-and-forth, called a tool loop, concludes on a response whose `stop_reason` is `end_turn`. These two values are not the complete set, since the API defines additional stop reasons.

```json
{ "stop_reason": "tool_use" }
```

```json
{ "stop_reason": "end_turn" }
```